**A social media scheduler that can be added to Claude**

Someone who writes for X (Twitter), LinkedIn, Substack, Threads, Bluesky, or Mastodon and wants a scheduling tool connected to Claude can find one on Claude's marketplace. The listing covers all six of those networks and offers an option labeled "Add to Claude". It sits at claude.com/marketplace/plugins/typefully, under the title Typefully - Social Media Scheduler.